A board-game publisher accesses Claude through Claude Models on Google Cloud (Anthropic managed) and wants a rules-testing agent to run simulations on the publisher's own VMs. A TypeScript developer expects to import a ready-made class and be done.

Self-hosted environments in Claude Managed Agents (beta), where tools execute on the developer's infrastructure, are supported on this platform, but the worker has to be written by hand. The pre-built workers, `ant beta:worker` and the Python, TypeScript and Go SDK helpers, don't support it. The custom worker calls the Environments Work endpoints directly, described at `https://platform.claude.com/docs/en/api/beta/environments/work.md`. It authenticates with Google Cloud credentials and needs `roles/claude.user` on the project. An environment key generated in the Console doesn't work there, and memory stores aren't supported on these self-hosted sessions.